**Decision guide: which workspace or organization should carry this traffic?**

These questions place a workload relative to Enterprise Frontier Safeguards (EFS), a beta offering, on Claude Models on Google Cloud (Anthropic managed).

*Does the workload contain protected health information (PHI)?* Keep it away from EFS. EFS is not a HIPAA-eligible service, and your Business Associate Agreement (BAA) does not cover it. Run PHI workloads in a separate organization with HIPAA readiness turned on. A separate workspace isn't enough, because an organization with HIPAA readiness on can't get EFS.

*Does your company have a BAA with Anthropic?* On this platform, a BAA by itself doesn't prevent EFS. HIPAA readiness requires a BAA, though, and that agreement rules out EFS on two other platforms, so check each platform separately. A company that holds both a BAA and Legacy Zero Data Retention (ZDR) should use EFS in a new organization.

*Should all traffic be under EFS, or only some?* EFS is a workspace-level setting that reaches every request and every model in the workspace. For partial coverage, send the EFS traffic to one workspace and the remainder to another.

*Is the traffic in the Default Workspace?* It has to go to another workspace to be covered, since the Default Workspace can't use EFS.

*Does your organization have a Legacy ZDR arrangement?* Create a new workspace and pick the **Enterprise Frontier Safeguards** card during creation. The Claude Console doesn't let you select that card for an existing workspace on **Legacy ZDR**.